**Effort, speed, region: three different settings for a Managed Agents agent. Do I need to learn three different mechanisms?**

No, there is one mechanism for all three. In Claude Managed Agents (beta), an agent's `model` field accepts either a plain model ID string, such as `"claude-opus-5-6"`, or an object. The string names the model and nothing else. To set `effort`, `speed` or `inference_geo`, switch to the object form and place each setting beside the model's `id`:

```json
{"id": "claude-opus-5-6", "speed": "standard", "effort": "high", "inference_geo": "global"}
```

You can include only the settings you care about. When you create the agent, the response fills in defaults for `model` fields you omitted, such as `effort`. Note that `inference_geo` returns a 400 error on a model that doesn't support it, and fast `speed` needs a model that supports fast mode.